**Quality Checking in the doc-coauthoring skill**

Quality Checking is a step in Stage 2 (Refinement & Structure) of Anthropic's doc-coauthoring skill, a workflow for writing documents with Claude defined in `skills/doc-coauthoring/SKILL.md` in the anthropics/skills GitHub repository. Stage 2 builds a document one section at a time through rounds of feedback and edits. The check tells Claude to watch for 3 consecutive iterations on a section that bring no substantial changes. At that point, Claude is to ask the user whether anything can be removed without losing important information.